**How to manage MCP tasks in the Claude Code terminal**

An MCP task is a tool call that an MCP server runs as a task and that Claude Code places in the background so Claude can keep working. The feature was announced in public beta on Nov 6, 2026. The steps below cover the common things a user does with these tasks.

**Check what is running.** Open the task view from the Claude Code terminal:

```
/tasks
```

MCP tasks can be seen there while they run.

**Stop a task.** The same `/tasks` view is where a task is stopped, for example an export that is no longer needed.

**Leave and come back.** Exiting Claude Code does not end a task that runs on a remote server; the job continues after the exit. To pick it up again, resume the same session in which the task was started. Because a remote task survives an exit, quitting is not a way to cancel it, and `/tasks` is the place to stop it.

**Turn off backgrounding.** To have Claude wait for an MCP task rather than move it to the background, set `CLAUDE_CODE_DISABLE_MCP_TASK_BACKGROUND`.